True collaboration between an AI agent and the people using it is one benefit Anthropic attributes to its model, and the company credits the model's conversational style as the cause. Anthropic states this about Claude in general on its solutions page for AI agents, where the idea is summed up in the phrase "AI agents with a human touch."